**Who answers a customer's question about app-billed Claude usage**

When a customer asks about Claude usage that an app charged to their organization, the app's owner answers, as with any other question about the app. Anthropic's part is limited to two pages in the customer's Claude Console: the approval page and the Linked platforms page. App owners should therefore give customers a way to contact them. This support arrangement is part of Linked billing, the beta Claude Platform OAuth feature for customer-paid Claude API requests.